A maker of subtitle-translation software reaches Claude through Microsoft Foundry. Its developer hand-wrapped every Messages call with logging, assuming the SDK's request hooks worked only on Anthropic's own API.

The wrappers can give way to SDK middleware, the Anthropic SDK hook that runs your code before a request is sent and after the response is received. On Microsoft Foundry it is available for the Messages API with all models. That status also holds on Amazon Bedrock, Amazon Bedrock (bedrock-runtime) and Claude Models on Google Cloud (Google managed).

The developer writes the logging once as a function that takes the request and the next handler. In Python it calls `call_next(request)`, returns the response, and is registered with `middleware=[logging_middleware]` when the client is created. Middleware runs on every attempt, so each automatic retry produces its own log entry.